A paralegal named Tomás has just heard back from a counterparty and wants to record the news, while his supervising attorney only wants to see where the deal stands. Both use the same command, `/corporate-legal:closing-checklist`, from the corporate-legal plugin in Anthropic's claude-for-legal repository. The skill takes an optional argument made of an item ID plus a status update, and that argument decides the mode. Tomás supplies one, so Claude runs Mode 3, which finds the item and updates it:

```
/corporate-legal:closing-checklist
CP-002: Acme responded, consent form attached, needs countersignature
```

The attorney types the command with nothing after it. With no status update provided, the skill falls to Mode 4, which reports the blocking items, the critical path and the days to close. In both cases the skill begins by reading the deal's `closing-checklist.yaml` file.